A background Claude Code task on Kwame's firmware project pushed its branch first and only afterward created the pull request with a `curl` call to the GitHub REST API. He assumed that order meant he would have to find the pull request on GitHub himself.

Agent view, the research-preview screen opened with `claude agents`, can still link it to the session's row. When Claude runs `gh pr checkout` or pushes to a branch, Claude Code looks the branch up with `gh pr view` and links its open pull request. The pull request doesn't have to exist at push time. Claude Code retries the branch lookup after up to five later `git`, `gh`, `glab`, or `curl` commands run in the same directory. A pull request created after the push, including one made through the GitHub REST API, gets its label when one of those retries finds it.